**Our .NET services already report traces through OpenTelemetry. Can calls to Claude show up there, or do I have to wrap each one myself?**

The Anthropic C# SDK supports OpenTelemetry tracing, so you don't need to wrap calls to get a span per request. Add the SDK's sources to your application's OpenTelemetry tracer provider with this call:

```csharp
AddSource("com.anthropic.sdk.csharp*")
```

Use the string exactly as written, including the trailing asterisk. With those sources registered on the tracer provider, the SDK emits one span, OpenTelemetry's record of a traced operation, for each request that it sends. Sending the spans on to your observability platform is part of your OpenTelemetry setup.